Context window sizes on Claude Models on Google Cloud (Google managed) come in two tiers. Claude 4.6 and later models, such as Claude Opus 4.6, Claude Sonnet 4.6, and Claude Opus 5.6, get 1M tokens. Claude Mythos Preview, a research preview offered to invited customers, also gets 1M tokens. Every other Claude model on this offering, Claude Haiku 4.5 for example, has a 200k-token window.